**Common fields on subscription, trusted-device and MCP tunnel activities**

`actor`, `type`, `id`, `created_at`, `organization_id` and `organization_uuid` appear on the subscription, trusted-device and MCP tunnel activities returned by the Claude Compliance API endpoint `GET /v1/compliance/activities`, such as `subscription_upgraded`, `trusted_device_enrolled` and `tunnel_created`. `actor` is included on each and is one of 12 actor types, among them `APIActor`, `UserActor` and `UnauthenticatedUserActor`. `type`, `id` and `created_at` are optional. `organization_id` and `organization_uuid` are optional and can also be null.